A change to the settings for an organization's Cowork OpenTelemetry monitoring export is logged by the Claude Compliance API as `org_cowork_otlp_settings_updated`. Turning the Cowork Agent on or off yields `org_cowork_agent_enabled` or `org_cowork_agent_disabled`. Turning on or off Cowork as a whole is logged under different names, `org_cowork_enabled` or `org_cowork_disabled`. Any of these can go in the `activity_types[]` parameter of `GET /v1/compliance/activities`.